**Q: Is Claude's browser use tool limited to clicking at x/y positions on a screenshot?**

No. The browser use tool on Claude Platform is a toolset, and it includes page-aware member tools such as `read_page`, `find`, `form_input` and `get_page_text`. Claude calls these alongside ordinary clicks and typing. As a result it can act on element references in addition to pixel coordinates, so both ways of targeting something on a page are available. Your application drives the browser and returns either screenshots or page state. This page awareness is part of what makes browser use a closer fit than the computer use tool for tasks that happen entirely inside webpages, like filling forms or reading content.